**Q: I'm new to the Claude platform and was reading through the workspace types. One of them is an "allowed inference geo." Is there a long list of regions to pick from?**

The list is short. In the Claude platform Workspaces API, the type is named `AllowedInferenceGeo`, and it has two possible values, both lowercase strings:

```
AllowedInferenceGeo = "global" or "us"
```

A value of this type is either `"global"` or `"us"`, and no third option is listed. When you write code that handles `AllowedInferenceGeo`, those are the two strings to use, spelled exactly as shown.